**If `./test-local.sh` passes, my change to Claude Code Base Action is fully tested. Correct?**

Not quite. The Claude Code Base Action contributing guide describes two rounds of testing for anyone modifying the action. Running `./test-local.sh` locally is the first. The second is a real GitHub Actions workflow: create a test repository, and in its workflow use your own branch as the action source.

```yaml
uses: your-username/claude-code-base-action@your-branch
```

Here `your-username` is the account that holds your fork and `your-branch` is the branch with your changes.